On Claude Platform on AWS, the computer use tool gives eleven models non-beta access to screenshot, mouse and keyboard control of a desktop through the Messages API. They are Claude Fable 5.2, 5.1 and 5; Claude Opus 5.6, 5.5, 5 and 4.8; Claude Sonnet 5.6, 5.5 and 5; and Claude Haiku 5.5. No Claude Mythos model is listed, as either available or beta. Compared with the Claude API's list of available models, the three Mythos entries (5.2, 5.1 and 5) are the only difference.